**Three signs on a tunnel's page in claude.ai**

An Owner opens an existing MCP tunnel in claude.ai and finds a **Beta token** listed. Another sees a **Beta** badge, and a third can't find **Connect tokens** anywhere on the page. In each case the tunnel is a research preview tunnel. Its separate upgrade procedure should be reviewed before anyone follows the regular Claude Enterprise setup steps.